For a stadium concert, a ticketing assistant regenerates the seat map through a slow custom tool. The application told Claude earlier that the job was underway. The map is now ready, and the developer is unsure how to signal that nothing more is coming.

This is async tools on the Messages API (Claude Opus 4.8 and newer): the first `tool_result` block had `status: "running"`, and the finished map goes in another `tool_result` block for the same call. Setting `status: "completed"` on that block marks the call as ended. Leaving out both `status` and `is_error` means exactly the same thing, so either form closes the call.

One combination is invalid. A block can't carry `status` together with `is_error`, and `is_error: false` counts. In batch processing, a `tool_result` block can't have a `status` field at all.